**Q: I'm fairly new to this. Does lowering effort by just one notch on Claude Sonnet 5.5 really change coding results much?**

It did in Anthropic's measurements. Effort is the setting that lets you exchange intelligence for lower cost, and Claude Sonnet 5.5's default is `high`. On Anthropic's internal agentic-coding benchmark of 370 test-graded repository tasks, Claude Sonnet 5.5 scored 77.8% at `high`. At `medium` it scored 62.7%, about 15 points lower.

The saving was real as well: `medium` cost $0.16 USD per attempt, about 48% of the $0.33 USD at `high`. So the step down removed a little over half the cost along with those 15 points. Both levels ran on September 24, 2026, with one attempt per task and no advisor model.